Handling shipment and returns operations through conversation, with a user's own AfterShip data connected to Claude, is the purpose of a plugin offered in the Claude marketplace. Once the data is connected, the user asks about shipments and returns in chat. That plugin is called AfterShip Post-Purchase, and the line that introduces it reads "Track shipments and returns with AfterShip context."